Satisfied customers and a stronger platform are the end of a chain that Anthropic calls a virtuous cycle in its case study on Grab. Working backward, customers are satisfied because merchants perform better and consumers can find engaging offers and diverse options. Those improvements appear when merchants optimize listings, launch targeted promotions, or add menu photos, acting on recommendations from Grab's Merchant AI Assistant, which runs on Claude.